A retired music teacher wants an online home for the community choir she directs. She knows roughly what it should say and who it is for, but nothing is built yet, and she is unsure how to get from her notion to pages that people can visit.

Build with WordPress, a plugin in the Claude plugin marketplace, includes a feature for this starting point. It is a guided site builder, and the plugin's listing says it "takes you from an idea to a working site." An idea is what she has, and a working site is what the choir needs.

To begin, she asks Claude to build her WordPress project, since the plugin's right skills activate automatically from such requests. The plugin also works with WordPress Studio for previews and deployment.